A local session transcript from the Compliance API (Claude Enterprise only) records what Claude was asked to do and what it returned. It is not a record of events on the device. Anthropic captures each conversation server-side as the client's requests reach the Claude API, installs nothing on the machine, and collects nothing beyond those requests. File and network activity therefore shows up only through tool calls and tool results, and anything that never reaches the API, such as local files the session never sent, is not captured.